**`stream_turn` and `update_memory` in Claude Commerce Agents**

`stream_turn` is the method of the Messages API runtime in Anthropic's commerce-agents repository that runs one conversational turn and yields events. The event types are `text_delta`, `tool_call`, `ui`, `cart_update` and `turn_complete`; the merchant agent emits `change_update` where the shopping agent emits `cart_update`. After the loop ends, the host calls `update_memory` to perform memory extraction, a step that exists only on the Messages API path.

```python
async for event in agent.stream_turn(messages, session, state):
    ...   # text_delta, tool_call, ui, cart_update (change_update on the merchant side), turn_complete
await agent.update_memory(messages, session)   # memory extraction; this path only
```